**Removing an entry from marketplace.json**

`marketplace.json` is the file in a connected GitHub or GitLab repository that holds the plugin entries of a synced organization plugin marketplace, a feature of Claude's Team and Enterprise plans. Deleting a plugin's entry from that file and then triggering a sync removes the plugin from the marketplace. One case behaves differently: when the entry belongs to the only plugin in the marketplace, the sync removes nothing.